**Q: Smallest way to get gopls running for Go files from a Claude Code plugin?**

Add an inline `lspServers` map to the plugin's manifest, `.claude-plugin/plugin.json`:

```json
{
  "lspServers": {
    "go": {
      "command": "gopls",
      "args": ["serve"],
      "extensionToLanguage": { ".go": "go" }
    }
  }
}
```

The outer key `go` is the server's name. `command` is the language server binary, and `serve` goes in `args` because `command` can't contain spaces unless it starts with `/`. `extensionToLanguage` maps the `.go` extension to the LSP language ID `go`, and the extension key needs its leading dot. Only `command` and `extensionToLanguage` are required. The config is a strict object, so any unrecognized key fails validation.